The **Refresh** button in Anthropic's Verification Portal verifies a linked cloud account again and links its new Claude Platform organization to yours. To use it, open the account on the portal's **Linked accounts** page and click **Refresh**. The button appears only for an AWS account or Google Cloud project that you linked with the steps in Link a cloud account.